**Checking whether members can tag chats and sessions with a key**

Before reporting on chat and session tags in Claude Platform's Usage and Cost Analytics API (beta, `analytics-usage-cost-2026-08-24`), a developer may want to know which tags members can put on chats and sessions. Use an Enterprise Admin API key that has the `read:project_tags` scope to send the List Project Tag Keys request. A tag is available for that use if the response shows `true` for its `allow_on_chats_and_sessions`, spelled `AllowOnChatsAndSessions` in Go and C# and `allowOnChatsAndSessions` in PHP and Java.